Per-request text, such as a status line, has one recommended position when a Claude API integration uses prompt caching: the end of the newest user turn, after the last cache breakpoint (the marker where cached content ends). On subsequent requests, each earlier turn should be resent exactly as it first went out, old status line included. Because the cache matches the request prefix byte for byte, removing or updating a past status line would invalidate what follows it.